**Per-message effort: the deferred start**

Per-message effort (beta on the Claude API, select models) does not always start where its `system` message sits. Unless the message comes directly after a `user` turn with new input, the level is held until the next `user` turn that has new input. Placement after an `assistant` turn is the typical case. A turn consisting solely of `tool_result` blocks is not counted as new input, so the pending level does not begin there.